**Identifier prefixes in the List remote sessions example response**

The Compliance API's List remote sessions endpoint (`GET /v1/compliance/apps/sessions/remote`) shows type prefixes on identifiers in its example 200 response. The session `id` starts with `cse_`, `user.id` with `user_`, `claude_project_id` with `claude_proj_`, `scheduled_task_id` with `trig_`, and `next_page` with `page_`. The exception is `organization_uuid`, a plain UUID. Despite its visible prefix, `next_page` is opaque and should not be parsed.

```json
"id": "cse_01A0000000000000000000000",
"organization_uuid": "00000000-0000-0000-0000-000000000000",
"claude_project_id": "claude_proj_01Nm7PqRsTuVwXyZaBcDeFgH",
"scheduled_task_id": "trig_01A0000000000000000000000"
```